**`compact_20260112`: platforms and limits with threads**

`compact_20260112` lets the API write a conversation's summary once the conversation reaches a token threshold. Message threads, the beta feature that keeps a Claude conversation on the server, accept one form of this edit, and they do so on three platforms: the Claude API, Claude Platform on AWS, and Claude in Microsoft Foundry. A related feature, compaction on demand, can't be used with threads.